**Q: We've got a pile of sign-offs in our change process and I'd like Claude Code to respect them automatically. Who should do what first, and what happens when Claude hits one of them?**

Anthropic's AI-native SDLC playbook starts with people, before any scripting. Engineering leadership, working with change management and compliance, lists the human approval gates that must survive, such as change management sign-off, release authorization and edits to protected paths. The platform engineer then expresses each gate as a hook, a script that runs before Claude acts and can allow, ask or block. When a hook stops an action, the playbook says the block should explain itself, so that both the reason and the route to approval appear in Claude's output.